Six models accept an advisory token budget for agentic loops when Microsoft Foundry is hosted on Azure: three Opus versions (Claude Opus 4.8, 5 and 5.5), two Sonnet versions (Claude Sonnet 5.5 and 5.6) and Claude Haiku 5.5. A developer planning to use Claude Opus 4.7, Claude Opus 5.6, or any Fable or Mythos model will not find it among them. This is the shortest model list of any platform that offers task budgets, the beta Messages API feature in question.